# Case study: four MCP servers and what each one costs members

An administrator in Claude Enterprise runs four MCP servers behind an MCP tunnel, all using private OAuth authorization servers. Each authorization server already has a tunnel route, which both sign-in methods need before anything else. With **Tunnel OAuth configuration**, an Owner types five values into the connector: Issuer, Authorization endpoint, Token endpoint, an optional Registration endpoint, and Requested scopes. With split metadata, two metadata documents are edited, and clients on the company's own network, such as Claude Code on a member's computer, can no longer sign in.

**Server A is new and uses split metadata.** It has no connector. Once both documents are edited, an Owner adds one and leaves **Tunnel OAuth configuration** off.

**Server B has an ordinary connector and adopts split metadata.** Nobody removes anything. After a wait of 5 minutes, Claude reads the metadata again at the next sign-in. Connected members might still need to connect again, because the `issuer` changed.

**Server C leaves Tunnel OAuth configuration for split metadata.** Waiting isn't enough. An Owner deletes the connector and recreates it with the setting off, and members have to connect again.

**Server D has an ordinary connector and adopts Tunnel OAuth configuration.** The Owner first removes the old connector, which obliges every member to connect again. In claude.ai, under **Organization settings > Connectors**, the Owner adds a custom connector, picks **Web** if asked for a type, and gives the server's tunnel hostname plus its path as the URL. With OAuth as the **Sign-in method**, the setting appears under **OAuth client**, inside **Advanced** when the dialog has it. The values can't be edited afterward, so a correction means removing and adding the connector once more.